Habit leads a ski resort's developer to type `2026-11-30` as the end of November when fetching claude.ai project names, and the shell script stops after the first response.

Both choices need fixing. Names for the IDs in a Usage and Cost Analytics API project report come from two Claude Enterprise Analytics API endpoints: Get Chat Project Usage for `claude_proj_` IDs and Get Project Usage for `chan_` IDs. Their `ending_date` is exclusive, so November 2026 takes these values:

```
starting_date=2026-11-01
ending_date=2026-12-01
```

Both endpoints are also paged. The script sends each request again with `page` set to the response's `next_page` value, and stops when `next_page` is `null`. The SDK and the `ant` CLI can do the paging instead. The lookup uses the same Analytics API key as the report. Reports by project are in beta, for Claude Enterprise organizations with access to project tags.